A Claude Managed Agents session can call an OAuth-protected MCP server with an access token that the developer never created. The token comes from an exchange that Anthropic performs: it signs a short-lived JWT naming the agent and the organization, presents it to the server's authorization server, and receives the access token back. The developer's part is a one-time credential setup. That signed JWT is the grant in workload authorization grants (WAG), a Claude API beta that organizations request access to.